The extra check on tool calls in Anthropic's subagent coding benchmark was part of the evaluation's safety setup: calls to the agents' two custom tools, a shell and a file editor, went through it. The reported costs on Claude Managed Agents leave this check out. With it counted, the saving from Claude Haiku 5.5 subagents under a Claude Opus 5.5 orchestrator with the delegation prompt is 27% (interval 25% to 30%), compared with the reported 32% against Claude Opus 5.5 alone at `medium` effort.